Rounded rectangles for components, each titled and subtitled with its file path, and curved bezier paths with arrow markers for the relationships between them, make up the visual vocabulary of an interactive codebase diagram. The paths are styled according to their type, and both shapes are generated dynamically in an `<svg>` element. These rendering patterns belong to the code map template, which the playground skill in Anthropic's Playground plugin uses for self-contained HTML pages that visualize codebase architecture.